**A "yes" in a result proves nothing about a person**

Your approval tool's call comes back with "approved", but that alone doesn't show that a human answered. In Claude Managed Agents (beta) with async tools, where tool calls come from the agent's scripts, the reply could have been sent by a script. In a self-hosted sandbox, it could come from any code able to use the worker's credential. The condition for a script is the same in every environment: one of its calls must be able to use a credential that the API accepts for `user.custom_tool_result`.